**Q: I'm a developer using the monthly API credits that come with Claude Max. If I cancel the plan, or get it refunded, do the credits I'm holding vanish at that moment?**

They don't vanish at that moment. On Claude Max, Ultra, and Team plans, cancelling or getting a refund for the plan stops new monthly API credits from arriving, but the credits you already have stay usable until they expire. These monthly credits expire at the end of each billing cycle, so that is your deadline for spending what remains. Plan on no further credits after that, and don't expect money back for leftovers, since included credits aren't purchased and can't be refunded.